**Q: New admin here. I'm connecting an AWS role in Claude Tag and there's a box for hosts. Can I list our own domain there, or use a wildcard?**

A wildcard works, but your own domain doesn't. The field is called **Allowed AWS hosts**, and on an AWS role connection in Claude Tag's federated agent access it accepts only hosts that end in `.amazonaws.com`. Both of these are valid entries:

```
s3.us-east-1.amazonaws.com
*.amazonaws.com
```

The first names one specific host, and the second is a wildcard. A host with any other ending, such as your company's domain, can't go in this field.